**Web search tool and web fetch tool**

The web search tool searches the web for information beyond the model's knowledge cutoff and returns cited sources. The web fetch tool retrieves the full content of specified webpages and PDF documents. Both are Claude API server tools, which run on Anthropic's infrastructure with no handler code in your application. This Python SDK request gives web search to Claude Opus 5.6:

```python
import anthropic

client = anthropic.Anthropic()
response = client.messages.create(
    model="claude-opus-5-6",
    max_tokens=4096,
    tools=[{"type": "web_search_20260209", "name": "web_search"}],
    messages=[{"role": "user", "content": "What is the latest on the Mars rover?"}],
)
```